An organization may want Claude Code sessions on its self-hosted runners to call internal APIs and use internal tools, yet not give those sessions the credentials of its services. Anthropic's answer, released in beta on December 18, 2026, is the self-hosted Agent Proxy for Claude Code, which lets the sessions use those internal resources while the service credentials are withheld from them.